**Our product's customers: do I add them as organization members?**

*I want a profile on Anthropic's side for each end customer of our app. The Admin API has members and invites, so I figured that was the place.*

That's the wrong API for it. User profiles for end customers belong to a separate API, called User Profiles, and are not part of the Admin API.

The Admin API, under `https://api.anthropic.com/v1/organizations/*`, manages your Anthropic organization itself: its members and roles, invites, workspaces and workspace members, API keys, service accounts and so on. Use it to administer the organization and its members, and look to User Profiles when what you need is a profile for one of your end customers.